`anthropic.claude-mythos-5-1` identifies Claude Mythos 5.1 on Amazon Bedrock, and `global.anthropic.claude-mythos-5-1` identifies it on Amazon Bedrock (bedrock-runtime). The two strings differ only by the leading `global.` on the bedrock-runtime ID. Neither is the same as the Claude API ID, `claude-mythos-5-1`, which has no prefix. Use of the model requires verification through Anthropic's verification programs.